A junior front-end developer at a language school has been handed a JavaScript project and told to add live video lessons. Her first question is simply how to get Zoom's library into the codebase.

The Zoom plugin's video-sdk/web skill describes two routes for installing the Zoom Video SDK for Web, npm and a CDN script, and marks npm as the recommended one. The package is named `@zoom/videosdk`:

```bash
npm install @zoom/videosdk
```

She then imports it in her code under the name `ZoomVideo`:

```javascript
import ZoomVideo from '@zoom/videosdk';
```

From that object she can create the client with `ZoomVideo.createClient()` and continue to initialization and joining. The CDN route differs: that script exports under the name `WebVideoSDK`, and some networks or ad blockers can block its domain, `source.zoom.us`.